In her first week at a law firm's library, a new research assistant keeps hearing three product names from one vendor and wants to know who makes them and how they differ. The vendor is Thomson Reuters, a global content and technology company that has spent more than 175 years building content and technology for professionals and institutions making consequential decisions. Anthropic's July 8, 2026 profile of the company says it now builds AI for legal, tax, accounting, compliance and other high-stakes professional workflows. Westlaw and Practical Law are its tools for legal research and practical guidance. CoCounsel Legal is its professional-grade legal AI platform, designed to give legal professionals answers they can defend. CTO Joel Hron summed up the company this way: "We're a technology company focused on professions that demand accuracy and precision."